A refresh does not always clear a 401 from Google Cloud's Agent Platform. If you signed in again, for example with `gcloud auth application-default login`, and Claude Code repeats `Google Cloud credentials expired or invalid`, test the identity independently of Claude Code. From the same shell, run `gcloud auth application-default print-access-token`. When the launching app owns the credential, or when `CLAUDE_CODE_USE_ANTHROPIC_GOOGLE_CLOUD` is set, other guidance applies in place of this test.